**We manage projects in Asana. What are these AI Teammates, and what happens when one reaches a decision that needs a person's judgment?**

Asana AI Teammates are prebuilt agents that use context from the Asana Work Graph. Each one has its own identity, scoped permissions and audit trail. Anthropic says they help teams handle multi-step work, and that decisions needing judgment are routed to the owner. Asana AI Teammates are listed on Claude Marketplace, Anthropic's catalog of partner tools and services, and were among the productivity apps announced there on November 4, 2026.